**Q: `thinking.display`: "updates" or "summarized"? What's the actual difference on Claude Fable 5.2?**

The difference is whether reasoning comes back along with the progress updates. Progress updates are the narration that Claude Fable 5.2 writes between tool calls, delivered in `thinking` blocks.

* `"updates"` returns those progress updates as text and keeps the model's reasoning hidden. This value is in beta.
* `"summarized"` returns both the progress updates and the reasoning.

An interface that should show only what the agent is doing next fits `"updates"`. One that should surface the reasoning too fits `"summarized"`. With either value, render the non-empty `thinking` blocks found between `tool_use` blocks.